**We'd like a nightly script to read the agent's notes straight from `/mnt/memory/<store>/` on the worker host. Will the files still be there?**

Only if a worker is holding that session at the time. In a self-hosted sandbox for Claude Managed Agents (beta), those directories are temporary local copies of the attached memory stores. The worker creates them when it claims the session, and it removes them when you stop the worker gracefully or when it finishes with the session.

Finishing happens in three cases: the session ends, you stop the session's work item, or the session stays idle for the worker's idle limit (60 seconds by default). A nightly job could easily find nothing at that path. The removal touches the local copies alone, and the memories themselves stay in the store.